**Common chains from `contact-center/android`**

The `contact-center/android` skill in the partner-built Zoom plugin (anthropics/knowledge-work-plugins) lists two common chains, meaning links to other skills in the same plugin. For Contact Center app and engagement context, it points to the `zoom-apps-sdk` skill. For Contact Center API automation, it points to the `rest-api` skill. The relative paths it uses are:

```
../../zoom-apps-sdk/SKILL.md
../../rest-api/SKILL.md
```